Migration from Claude Fable 5.1 to Claude Fable 5.2 changes the base price, shown here per million tokens (MTok), while five headline specifications hold steady.

| | Claude Fable 5.1 | Claude Fable 5.2 |
| :-- | :-- | :-- |
| Input / output per MTok | $10 / $50 | $8 / $40 |
| Context window | 1M | 1M |
| Max output | 128K | 128K |
| Thinking | Adaptive (always on) | Adaptive (always on) |
| Default effort | `high` | `high` |
| Reliable knowledge cutoff | June 2026 | June 2026 |

Claude Fable 5.1 is the legacy model, and Claude Fable 5.2 is the current Fable model.